**An extra site for one helper has to pass the session agent's list first**

A team wants one helper agent to read `example.net`, a site that the agent running the Claude Managed Agents (beta) multiagent session does not allow. Writing the domain into the helper's definition does not achieve that, because the helper's web tool is limited to hosts that both lists cover. The rule applies to any agent in the `predefined_agents` list of `subagents` that sets its own `allowed_domains` on `web_search` or `web_fetch`: such an agent can narrow the tool's reach and can never widen it.